**Q: I pay for Claude Max. Do I have to put a credit card into the developer Console before I can try building against the Claude API?**

No card is needed. Max comes with monthly Claude API credits, and so do Ultra and Team plans, discounted Team plans included. You claim the credits by linking a Claude Console organization (your account on Claude Platform, at platform.claude.com) to your subscription. After that, the credits land in the linked organization on each billing cycle, or every month if your plan is annual. You can spend them on building and running applications and agents of your own, and Claude Platform doesn't require you to add a payment method for that.